"Retrying a refused request on another model," Anthropic's example of a do-it-yourself fallback on Claude Platform, does not end when the second model answers. A refusal is a request that a Claude model declined. The pattern has the application detect it and resend the request elsewhere, and its last step concerns what follows: the conversation is kept on the second model, so later turns go there and do not return to the model that refused.